A houseplant-care app diagnoses yellowing leaves with Python code built on the first-party `Anthropic()` client. Now that the company wants its Claude usage to run through AWS, a developer has started sketching a translation layer to rewrite every request.

That layer is unnecessary on Claude Platform on AWS, the Anthropic-operated route to Claude through AWS infrastructure. Only the constructor changes. Calls such as `client.messages.create(...)` and `client.beta.sessions.*` are written the same way, and model IDs stay bare, without a provider prefix. Some per-feature exceptions to parity exist, so the features in use are worth checking.

```python
from anthropic import AnthropicAWS

client = AnthropicAWS()  # was: Anthropic()
client.messages.create(
    model="claude-opus-5-6",
    max_tokens=1024,
    messages=[{"role": "user", "content": "Why are my fern's leaves yellow?"}],
)
```

The new client comes from `pip install -U "anthropic[aws]"` and needs `AWS_REGION` and `ANTHROPIC_AWS_WORKSPACE_ID`, neither of which has a default.